**`readOnlyHint` and `idempotentHint` for MCP retries**

`readOnlyHint` and `idempotentHint` are tool annotations in the Model Context Protocol (MCP), version 2026-07-28, that can help a client decide whether it is safe to retry a tool call. They matter when the response to a `tools/call` request is lost: the tool may already have run, so calling it a second time can repeat its effects. The specification offers this use of the two annotations for tools that come from trusted servers.